**Getting `Voice stream error: WebSocket upgrade rejected with HTTP <status>` in Claude Code, with a 4xx code. Network down? Will it retry?**

The network isn't down. A server refused the voice dictation connection with the HTTP status shown. For a status in the 400 range, the usual causes are a stale sign-in, or a proxy or bot-protection service responding instead of the transcription service. Refresh your sign-in with `/login`, and if the status persists, look for a VPN or proxy on your network path.

Claude Code doesn't retry a 400-range status. For a status outside that range, it retries once before displaying the message, provided you're still recording when the rejection comes in.